A 404 from the API while managing an organization webhook endpoint with the Anthropic Terraform provider has two documented causes: the `org:admin` token is tied to a workspace that is not the default workspace, or Anthropic has not enabled the feature for that organization. The resource in question is `anthropic_beta_organization_webhook`, and the credential used with it has to be an organization-level one.